**Q: Hooks, subagents, skills, plugins, MCP servers... I keep mixing these up. What is each one good for in Claude Code?**

The claude-automation-recommender skill in Anthropic's claude-code-setup plugin gives each type a "best for" description:

- **Hooks** suit automatic actions on tool events, such as format on save, lint, or blocking edits.
- **Subagents** are specialized reviewers or analyzers that run in parallel.
- **Skills** hold packaged expertise, workflows and repeatable tasks. Either Claude invokes them or the user does, via `/skill-name`.
- **Plugins** are collections of skills that can be installed.
- **MCP servers** provide external tool integrations, such as databases, APIs, browsers and docs.

By those descriptions, linting after an edit is a job for a hook, while reaching a database is a job for an MCP server.